Before a wholesale coffee company adds a finance plugin to Claude, its data analyst, Tomasz, is asked to write down which operations the plugin exposes. The plugin is Finaloop, and its Claude marketplace listing has a Tools section with nine entries:

```
get_fdql_syntax
list_datasets
get_dataset_schema
list_my_companies
execute_query
get_distinct_values
get_sample_rows
open_transactions_requiring_input
open_integration_connection
```

Tomasz sorts them by prefix for his notes. Four begin with get: get_fdql_syntax, get_dataset_schema, get_distinct_values and get_sample_rows. Two begin with list: list_datasets and list_my_companies. Two begin with open: open_transactions_requiring_input and open_integration_connection. The remaining tool is execute_query. The Finaloop listing gives the names only, so his note records the nine identifiers exactly as written, alongside the listing's stated purpose of running a business from a Claude conversation on accrual-grade accounting data.